Dmitri is building an admin screen for a publishing house. Staff need buttons to start a run of work, browse the existing ones, open one, edit it, put it aside or remove it.

The beta Bedrock API, described in the Claude Platform docs, calls these runs sessions and gives each button an endpoint:

```
POST   /anthropic/v1/sessions                        create
GET    /anthropic/v1/sessions                        list
GET    /anthropic/v1/sessions/{session_id}           get
POST   /anthropic/v1/sessions/{session_id}           update
DELETE /anthropic/v1/sessions/{session_id}           delete
POST   /anthropic/v1/sessions/{session_id}/archive   archive
```

On the single-session path, the HTTP method picks the action: `GET` fetches, `POST` updates and `DELETE` deletes. Archiving and deleting are separate operations, so Dmitri wires "put aside" to the `POST` on `/archive` and "remove" to `DELETE`, filling in `{session_id}` each time.